Hired last week to maintain a true-crime research tool, an engineer inherits a service that calls Claude Fable 5 and shows a generic error box whenever a request comes back refused. He wants a walkthrough that explains how to notice the refusal and give the question to some other model, so he doesn't have to design it from nothing.

The Claude cookbook has a guide that matches: "Classifier fallback and billing for Claude Fable 5", at https://platform.claude.com/cookbook/fable-5-fallback-billing-guide. It shows two things he needs in order: detecting a refused request, then falling back, which means sending that request to another model. The guide treats fallback both on the server and in the SDK, so he can follow whichever placement suits the tool. It is written for Claude Fable 5, the model his service already uses.